**Reference Sheet: The 13 Tools of Descrybe Legal Engine**

Descrybe Legal Engine is a Claude marketplace plugin whose Descrybe Connector supplies Claude with research tools for U.S. primary law. Its listing names 13 tools. The table sorts them by the first word of each name.

| First word | Count | Tools |
|---|---|---|
| analyze | 1 | `analyze_legal_question` |
| search | 3 | `search_cases_by_concept`, `search_case_text`, `search_laws_and_rules` |
| find | 2 | `find_case_from_reference`, `find_cases_that_cite` |
| extract | 1 | `extract_case_references` |
| get | 4 | `get_case_details`, `get_case_pdf`, `get_case_passages`, `get_case_summary` |
| check | 1 | `check_case_status` |
| verify | 1 | `verify_quote` |

**The largest group.** Four tool names begin with "get". The listing says that the connector can retrieve summaries, case PDFs and focused opinion passages, which match `get_case_summary`, `get_case_pdf` and `get_case_passages`. The fourth member of the group is `get_case_details`.

**Two tools that begin with "find".** Their names point to different tasks. `find_case_from_reference` matches the stated ability to find a case from a citation or a messy reference. `find_cases_that_cite` matches the ability to find citing cases, meaning the cases that cite a given case.

**Treatment status.** The connector can also check a case's treatment status, and `check_case_status` is the tool named for it. The listing mentions this capability directly before finding citing cases.